A team building a code review bot keeps its reviewer agent and nightly job in git. After every prompt tweak, someone copies the new agent version into the job's config by hand.

The `ant apply` CLI command, which creates and updates Claude API resources from files, removes that chore. Files name each other by relative path, and agent and skill references get pinned to whichever version was just applied. An edit to `reviewer.md`, or to a skill, therefore updates everything that references it in the same run.

```markdown
---
name: Nightly review
agent: ../agents/reviewer.md
environment_id: ../environments/cloud.yaml
resources:
  - path: ../memory_stores/review-notes.yaml
    access: read_write
---

Review any open pull requests. Start with the oldest.
```

Paths also work inside objects. In this deployment file's `resources` entry, the sibling key `access` is kept. `ant apply` needs CLI version 1.30.0 or later.